**Tool Reference: The 16 Tools of Crunchbase MCP**

Crunchbase MCP, which Crunchbase offers through the Claude marketplace, exposes 16 tools. Every tool name begins with the prefix `cb_`, and the names can be sorted into three groups by what follows that prefix.

**The `cb_expert` group (six tools)**

- `cb_expert_build_search`
- `cb_expert_query_answer`
- `cb_expert_query_domain`
- `cb_expert_resolve_entity`
- `cb_expert_submit_feedback`
- `cb_expert_submit_search_feedback`

This is the largest set of tools that share a second word in their names. Two of the six have "query" in the name and two have "feedback."

**The `cb_list` group (four tools)**

- `cb_list_create`
- `cb_list_add_entities`
- `cb_list_get`
- `cb_list_query`

These are the list tools. Crunchbase MCP lets a user save companies as they turn up during research and come back to the saved list later. Crunchbase summarizes the idea in one sentence: "A search today becomes a pipeline you monitor over time."

**The remaining six tools**

- `cb_entity_autocomplete`
- `cb_entity_get`
- `cb_search_query`
- `cb_knowledge_center`
- `cb_reference`
- `cb_metering_get_state`

Two of these share the `cb_entity` prefix, while the other four each stand alone.

**Names that are easy to confuse**

The word "query" appears in four tool names: `cb_expert_query_answer`, `cb_expert_query_domain`, `cb_list_query` and `cb_search_query`. Three names contain "get": `cb_entity_get`, `cb_list_get` and `cb_metering_get_state`. Six expert tools, four list tools and six others add up to the total of 16.